The `summarize-channel` command in the partner-built Slack plugin (anthropics/knowledge-work-plugins) sets formatting rules for the channel summary that Claude writes. The summary should stay scannable, using short bullet points grouped by topic. On attribution, the command says: "Mention who said what when it's relevant (e.g., decisions, action items)." Naming a speaker therefore depends on relevance, with decisions and action items given as the examples.